Claude for Teachers accepts the class data that a teacher already maintains and uses it for lesson planning. That data can include the roster, scores, attendance and the notes the teacher has written. From these records, Claude plans differentiated lessons, which means it prepares work for each group of students in the class. The input is material the teacher is already keeping.